**Even the append-only fix can disturb live conversations**

A team rewrites its Claude API client so it only ever appends to history, then ships it. That release can itself be a change in conversations underway on models with preserved thinking, like any release touching the system prompt or tools. Rolling those conversations back to an older prompt is no cure, because it would invalidate their newest thinking. The version to keep sending is whatever `system` and `tools` each conversation's last successful request used, as its latest thinking came after them. A change made for safety still reaches those conversations, as an appended system message or `tool_removal` block.